**`status: overdue` in the `/deadlines` skill**

`status: overdue` is the state that a deadline enters in the `/deadlines` skill when its due date passes and it has not been marked complete. The skill is the deadline tracker of the legal-clinic plugin for law school clinics, in the repository anthropics/claude-for-legal. An overdue deadline shows in every report until someone explicitly resolves it, and it never closes automatically.

```yaml
status: overdue
```